**EFS status reporting: one field, one event**

Enterprise Frontier Safeguards (EFS) status reporting on Claude Platform has two parts for a platform that offers EFS to its customers. The field `programs.efs` (`Programs.Efs` in C# and Go) sits on each customer's user profile and holds the status itself. The webhook event `user_profile.program_status_updated` plays the smaller role: it announces that the status might have changed, and it contains no status. A platform therefore treats the event as a prompt and reads the answer from the field, which appears when the profile is retrieved with `GET /v1/user_profiles/{id}`.